A physics lecturer is scripting a handout that needs exponents in equations and lowered digits in formulas. Anthropic's `pdf` skill, kept in the anthropics/skills repository, handles these in the Python library ReportLab with XML markup tags placed inside `Paragraph` objects. It avoids Unicode subscript and superscript characters because ReportLab's built-in fonts lack those glyphs and show solid black boxes.

```python
from reportlab.platypus import Paragraph
from reportlab.lib.styles import getSampleStyleSheet

styles = getSampleStyleSheet()

# Subscripts: use <sub> tag
chemical = Paragraph("H<sub>2</sub>O", styles['Normal'])

# Superscripts: use <super> tag
squared = Paragraph("x<super>2</super> + y<super>2</super>", styles['Normal'])
```

`<sub>` makes a subscript and `<super>` makes a superscript. The lecturer also draws some labels directly on a canvas. For such canvas-drawn text, which is not in a `Paragraph`, the skill says to adjust the font size and position manually rather than use Unicode characters.